A language-learning app generates practice dialogues through Claude Models on Google Cloud (Anthropic managed). Its backend developer created a bucket in the company's own cloud account during setup. She now wants to tell her manager how long the encrypted material from each lesson request remains in it.

With Enterprise Frontier Safeguards (EFS), in beta, that material is called Sealed Safety Data. It covers prompts, responses, and model reasoning, encrypted in Anthropic's format, and EFS requires that it go to customer-owned storage.

On Claude Models on Google Cloud (Anthropic managed), Sealed Safety Data stays in the customer's bucket for a limited time known as the retention period. It runs up to 28 days from the moment the request is sent. Her answer applies to Sealed Safety Data specifically. Transcripts, the readable copies of prompts and responses, are a separate category of data in EFS.